On macOS, the local Microsoft 365 connector in Claude Desktop on 3P has an additional trigger for falling back to browser sign-in when `microsoftAuthBroker` is at `auto`: the OS identity broker rejecting the app's sign-in request. The most common causes of a fallback on macOS are a broker redirect URI missing from the local-mode app registration and a missing Extensible SSO configuration profile. After fixing the cause, restart Claude Desktop.